`criticalSystemReminder_EXPERIMENTAL` is an optional string field of `AgentDefinition`, the TypeScript Agent SDK type that configures a programmatically defined subagent. Its text is added to the system prompt as a critical reminder. As the suffix of its name indicates, the field is experimental. The system prompt itself is set by the required `prompt` field.

```typescript
const agent: AgentDefinition = {
  description: "Use for test maintenance",
  prompt: "You maintain tests.",
  criticalSystemReminder_EXPERIMENTAL: "Do not delete failing tests."
};
```